**New here. Some TypeScript examples for Claude pass an API key to the client and others pass nothing at all. Which one is right?**

Both are correct, and they do the same thing when the `ANTHROPIC_API_KEY` environment variable holds your key. The Anthropic TypeScript SDK reads that variable by default. The explicit form spells out the default:

```typescript
const client = new Anthropic({
  apiKey: process.env["ANTHROPIC_API_KEY"]
});
```

The short form leaves the `apiKey` option out:

```typescript
const client = new Anthropic();
```

With either constructor, `client` is your entry point to the Claude API, for instance through `client.messages.create(...)`. If you choose the short form, make sure that the variable is named exactly `ANTHROPIC_API_KEY`, because that is the name the SDK uses for its default.